An engineer at a mobile game studio is tallying the automated Claude work across the company. His script finds the marketing team's recurring cloud jobs, yet almost none of the recurring coding jobs that the backend team set up. He suspects a bug and starts rewriting the script.

The script may be fine. It reads the remote session list of the Compliance API, which Claude Enterprise organizations call with a Compliance Access Key to list sessions in the cloud. That list returns cloud runs of Cowork scheduled tasks, but it does not return most runs of Claude Code cloud scheduled tasks.

The fix is to label the tally accurately. It can count Cowork task runs from the list, and it should state that Claude Code cloud scheduled task runs are largely absent. A low count for those runs says little about how often they ran.